A customer key is an optional part of a linked Enterprise Frontier Safeguards (EFS) workspace on Claude Platform. It is an encryption key from the customer's own cloud account, which the company registers with Anthropic. When creating the workspace, you select it in the Claude Console dialog or pass it as `external_key_id` in the Admin API. The attach is permanent. Archiving the workspace and deleting the user profile still won't let you delete Anthropic's record of the key.